Olivier Grenet, CTO and co-founder of the digital asset management company Wedia, described his clients' problem in Anthropic's case study: "We have clients who produce thousands of images per month, 20,000 to 30,000 images. And we need to allow everyone to access and promote them." He added, "The real issue is finding the image." Wedia therefore needed a way to generate accurate, detailed image metadata automatically and at scale, with support for multiple languages because its client base is global.